**All I added was a `container_name` so the logs are easier to find. That's harmless for a gapless rollout of our Claude Enterprise MCP tunnel, isn't it?**

It isn't. The no-gap Docker Compose change starts a second Compose project from the same directory before stopping the first, and it requires a `docker-compose.yaml` with none of the following:

- `name`
- `networks`
- `ports`
- `container_name`
- a named volume

A single one of them disqualifies the install, so your `container_name` line is enough. With that file, you deploy the change with a gap: the host takes no new requests until open calls end and the new tunnel client connects. The other no-gap conditions, such as staying below the tunnel client limit, apply separately.